**Q: We've written several skills and want to ship them together in Claude for Government. What's the minimum packaging?**

Bundle them in a plugin. The smallest valid package is the manifest plus a skill folder under `skills/`:

```text
acme-skills.zip
├── .claude-plugin/
│   └── plugin.json
└── skills/
    └── brand-guidelines/
        ├── SKILL.md
        └── palette.csv
```

`plugin.json` can be as short as this:

```json
{"name": "acme-skills", "version": "1.0.0", "description": "Agency writing skills"}
```

Each skill is one folder inside `skills/`. It holds a `SKILL.md` whose frontmatter carries a `description` and a `name` that matches the folder name, and any reference files sit beside it. The general skill authoring guide describes scripts and binary assets, but Claude for Government rejects an upload that contains them.